**Q: My reports have several columns per page and sections nested inside other sections. Surely pulling out the plain text is all a parser like LlamaParse needs to do?**

LlamaParse takes the opposite view. Its listing in the Claude marketplace names complex page layouts, specifically multiple columns and nested sections, as a case that needs "dedicated layout parsing, not just text extraction." Text extraction gets the words off the page, while layout parsing also deals with how the page is arranged.

Reports like yours are among the document types for which the listing calls LlamaParse especially helpful. The plugin connects Claude to the LlamaParse service so that Claude can read, search, and pull structured data from such files.